**Q: I used Claude Desktop on this computer before our company moved us to the third-party setup. Do I have to track down my old tasks by hand?**

The import wizard in Claude Desktop on third-party (3P) looks for them. Step 2, labeled **Claude & Code**, scans the machine for tasks and Code sessions from an earlier Claude Desktop install and lists what it finds. You then choose how far back to include.

Open the wizard from **Settings > Import & export** by clicking **Import…**. It's available only after your administrator turns import on, and importing earlier local sessions through the wizard is turned off when the administrator has set `allowedOrganizationUuids`.